**Decision guide: should this Workspace move from zero data retention to 30-day retention?**

The Claude Console lets an organization on zero data retention (ZDR) switch an individual Workspace to 30-day retention. The questions below cover what to weigh before making the switch.

**Does your organization have the setting at all?** It exists only for organizations on the Claude API that use ZDR. If your organization already retains data for 30 days, the setting isn't there and there is nothing to decide.

**What happens to the Workspace's data?** After the switch, Inputs, Outputs, and other data from that Workspace are kept for 30 days by default. Anthropic may access them for safety and security purposes.

**How far does the change reach?** It stops at the Workspace boundary. The organization's ZDR no longer applies to the switched Workspace for as long as retention stays on, and every other Workspace is unaffected.

**What are you agreeing to?** A confirmation dialog presents terms that must be accepted before retention turns on. Accepting them acknowledges that Section F of the Service Specific Terms applies to the Workspace and supplements your organization's agreement with Anthropic.

**Can you reverse it?** That depends on the Workspace:

| Workspace situation | Turning retention off |
|---|---|
| Uses customer-managed encryption keys | Not possible |
| Has a program that requires retention | Possible, but that program is removed |
| Neither applies | Possible |

Where reversal is possible, it is done on the **Data retention** page at platform.claude.com/settings/privacy, the same page used to turn retention on.